Sofia maintains a billing application she inherited and wants to know where refunds are calculated. Her habit with other assistants is to hunt down the likely files herself and paste them into a chat window one by one, and she often guesses wrong.

Claude Code can do that hunting. Whenever it needs to understand something about a codebase, it uses a search tool to search through the code and reads files on command. Sofia can ask Claude Code where refunds are calculated and let it search the project and open the relevant files itself. It does not depend on a prebuilt index of the entire codebase or on a vector database; it collects the context for her question at the time she asks it.